An open-source maintainer opens a suggested security fix and finds comment lines at the top. He wonders whether he has to delete them before applying it. He does not. In the Claude Security plugin for Claude Code, each `F<n>.patch` file is the raw diff git wrote (`F<n>.diff`) with a `#`-comment header above the first `diff --git` line, and `git apply` ignores that header.

The header is written for the person reviewing the patch. It names the finding and gives the trust label, which is "verified by a panel of agents". It lists the three claims (`targeted`, `no_new_vulnerability` and `behaviour_unchanged`) with their evidence, and it includes the one-line apply command. When `untested` is true, meaning no test in the project's own suite exercises the patched code, the header also carries a coverage notice.